`client.beta.sessions.create` in the Python SDK accepts a `budget` dictionary that caps a Claude Managed Agents session's list cost, its consumption priced at public list rates. This call sets the cap at $25.00:

```python
session = client.beta.sessions.create(
    agent=AGENT_ID,
    environment_id=ENVIRONMENT_ID,
    budget={
        "type": "limit",
        "max_list_cost": {"amount": "2500", "currency": "USD"},
    },
)
```

The `amount` is counted in cents (minor units), so `"2500"` means twenty-five dollars and not twenty-five hundred.